code-simplifier is an official Claude Code plugin for code refactoring: it simplifies code while preserving its functionality. feature-dev, also official, is for feature development and provides an end-to-end feature workflow with agents. The plugins reference of the claude-automation-recommender skill lists both of them in its Development & Code Quality table.